**Worked example: from activity log to status report with a Skill**

A developer wants Claude to write daily status reports through the Claude API using the Anthropic Python SDK. She uses a Skill, a folder whose SKILL.md file tells Claude how a task should be done. Her folder, `status-report-skill`, holds the rules for a good report: the sections, the tone, the way to summarize, and the treatment of blockers.

She first creates the Skill, passing the folder through the `files_from_dir` helper from `anthropic.lib`:

```python
import anthropic
from anthropic.lib import files_from_dir

client = anthropic.Anthropic()

skill = client.skills.create(
    display_name="Status Report Generator",
    files=files_from_dir("status-report-skill"),
)
```

The returned object has an `id`, which future requests use to reference the Skill. With the day's log stored in a string named `activity_log`, she sends one request to `claude-opus-5`:

```python
response = client.messages.create(
    model="claude-opus-5",
    max_tokens=4096,
    container={"skills": [{"type": "custom", "skill_id": skill.id, "version": "latest"}]},
    tools=[{"type": "code_execution_20250825", "name": "code_execution"}],
    messages=[
        {
            "role": "user",
            "content": f"Generate the daily status report from this activity log:\n\n{activity_log}",
        }
    ],
)
```

The `container` argument attaches the Skill, and the `tools` argument enables code execution, which Skills require on the API. Her prompt contains one line of instruction plus the log, with nothing about formatting. The report comes back formatted as the Skill specifies, with its sections, tone, and blocker handling all drawn from the SKILL.md file she uploaded.